Asked what eats his time, a plumber named Dev types only "paperwork." He is setting up Anthropic's Small Business plugin between jobs and wonders whether a vague reply will set off a long interrogation.

It should not. The onboarding checklist of the plugin's `smb-onboard` skill tells Claude to ask its seven interview questions one at a time and to wait for the full answer before moving to the next. When an answer is vague, the rule is: "One follow-up is fine if an answer is vague; do not drill further." So Claude may ask Dev once what kind of paperwork he means. Whatever he says in reply, the checklist has Claude stop probing there and continue to the next question, which is about the tools he already uses day-to-day.